# Timeline: one incident under the On-Call Kit lifecycle sweep

This example follows an incident in a channel built with Anthropic's oncall-kit. It applies only where the channel runs the lifecycle sweep, a scheduled routine that periodically checks every open incident for signs that it has been abandoned. Under the sweep, an incident is in one of four states: `active` and `stale` count as open, and `mitigated` and `resolved` count as closed.

**An alert fires.** The Claude agent posts a diagnosis in its fixed shape. It opens with what's happening, then gives the root cause with a confidence level, the blast radius, a proposed fix and what was ruled out, and ends with a "would change my mind" line.

**A human declares an incident.** The state is now `active`.

**The incident goes quiet.** The agent flags it `stale`, which means it found three independent signs: the thread has been quiet past the policy window, nothing in the alert feed names the incident, and the symptom is absent from the latest *finished* run. The flag comes with a one-line evidence summary, so disputing it costs little. It asks someone to close the incident or post an update, and it closes nothing.

**A human posts an update.** The incident returns to `active`.

**A human ships a fix.** It becomes `mitigated`: the fix is in and the incident is still being watched.

**The symptom comes back.** The state reverts to `active`, and a second fix makes it `mitigated` again.

**A human confirms it is done.** The incident reaches `resolved`, the final state. A human could also have closed it directly from `active` or `stale`.

Closing and reopening belong to humans alone; `stale` is the single state the agent reports on its own.